Altana, described as the AI-powered Product Network connecting the global supply chain, appeared as a customer in Anthropic's August 20, 2025 announcement of premium seats for Claude business plans. Peter Swartz, its Co-founder and Chief Science Officer, said that Claude Code and Claude had accelerated Altana's development velocity by 2-10x. He also said: "We're taking on significantly more ambitious projects as a result."